**Why oversized screenshots cause missed clicks in Claude computer use**

A computer use integration has two sides: the model, which looks at a screenshot and predicts where to click, and the harness, the developer's code that sends the screenshot and executes the click. Anthropic's guide of May 13, 2026, "Best practices for computer and browser use with Claude", calls click accuracy the foundation of such an integration, since a missed click leaves forms unfilled, buttons unpressed and workflows failed.

The two sides share a coordinate space. For a screenshot sent to Claude's Computer Use API, the model returns click coordinates in the space that the developer specified through `display_width_px` and `display_height_px`. The API also has internal processing limits on image size. For the Claude 4.6 family (Opus 4.6, Sonnet 4.6, Haiku 4.5), the long edge may be at most 1568 pixels and the whole image at most 1.15 megapixels. An image over either limit is downscaled before the model sees it.

After such a downscale, the model clicks from a degraded version of the image while the harness still expects coordinates aligned to the original resolution. Anthropic identifies this mismatch between the coordinate space and the perceived image as the primary cause of click inaccuracy at high resolutions. It reports consistently observing significant accuracy degradation when images exceed the limits.

The remedy is to downscale every screenshot to fit before sending it. Anthropic calls this the single highest-impact optimization and says it is worth more than almost any other. One duty follows from it: the returned coordinates are in the display resolution that was specified, so the harness must scale them back to the actual screen resolution before executing the click.